**Q: The Claude Code extension ships its own binary, but I'd rather the VS Code chat panel ran the `claude` I manage myself. Is that a drop-in swap?**

You can do it, though it isn't quite drop-in. When the Claude Code VS Code extension already bundles a binary, set `claudeCode.claudeProcessWrapper`, the setting for the executable that launches the Claude process, to a `claude` binary from Claude Code v2.1.339 or later. An earlier binary reads the bundled binary path as a prompt and can fail with `unknown option` errors.

Expect side effects once the setting has a value. For example, conversations can start in a different permission mode, which governs when Claude asks for approval, and terminal and tab access is unavailable.